The Migration to AWS plugin on claude.com connects to two MCP (Model Context Protocol) servers, which its listing says are for enhanced accuracy. The first, AWS Pricing, supplies real-time cost data and has an offline fallback. The second, AWS Knowledge, supplies service documentation, regional availability and architecture best practices for Amazon Web Services.